When a local wheel of the Claude Agent SDK for Python needs a particular Claude Code CLI release inside it, such as 2.0.0, the build script takes that number through its `--cli-version` flag: `python scripts/build_wheel.py --cli-version 2.0.0`. To build with a chosen version such as 0.1.4, the flag is the similarly named `--version`, as in `python scripts/build_wheel.py --version 0.1.4`.